# Troubleshooting: Preserved Thinking Diagnoses That Name No Obvious Edit

When the Claude API drops a replayed `thinking` block or returns a 400 under preserved thinking, the diagnosis usually includes a `pattern` word and a `kind` describing what changed in the conversation. A few outcomes are less direct. To work through them, compare the failing request with the one before it; the diff script `prefix_diff.py` prints attribution lines for such a pair.

**Symptom: pattern `unknown`, kind `blocks_removed` or `blocks_replaced`.**
The history became shorter in a way the API has no more specific name for, or several edits happened together. Read the attribution lines, which look like `messages[i..j] removed` or `replaced by 1 message(s)`, and apply the same fix you would for truncation or compaction.

**Symptom: pattern `foreign_prefix`, kind `unrelated`.**
A thinking block from some other conversation was replayed. There is no pair diff to read, since the block belongs elsewhere. Inspect session keys and multiplexed stores, and repair the keying. This pattern appears on long conversations. On a short one, the same bug shows up as an ordinary `multiple` / `system_and_tools_changed`.

**Symptom: a 400 saying "cannot be modified".**
This is `thinking_modified`, an error of its own. The text of a replayed thinking block was truncated, summarized or re-wrapped, typically by a store that trims or reformats it. Save and resend the block byte for byte.

**Symptom: a drop or a 400 with no pattern at all.**
If the diff shows no change and the digests of the two requests match, the harness is not at fault. Report the request id to Anthropic.